An MCP server that will run as a cloud service, integrate with a web application or serve several clients at once needs a transport suited to remote use. For these cases, the mcp-builder skill's MCP server best practices reference in Anthropic's anthropics/skills GitHub repository points to streamable HTTP. Communication runs in both directions over HTTP, the server can notify its clients, many clients can connect simultaneously, and deployment as a web service is possible.